The web search tool is a Claude API server tool, meaning Anthropic runs it. It is enabled by adding an entry with type `web_search_20260209` and name `web_search` to `tools`. Claude performs the search on Anthropic's infrastructure, and the cited results arrive in the same response. With the Python SDK:

```python
client = anthropic.Anthropic()
response = client.messages.create(
    model="claude-opus-5-6",
    max_tokens=4096,
    tools=[{"type": "web_search_20260209", "name": "web_search"}],
    messages=[{"role": "user", "content": "What is the latest on the Mars rover?"}],
)
print(response.content)
```